Traffic at a lunch-ordering assistant for office cafeterias is concentrated around noon. Filling in a capacity request, the engineer is about to paste in yesterday's total token count, cached menu text included.

Both choices would misstate the need. In the **Request higher limits** form for Claude Platform on AWS, the **Input** and **Output** boxes under **Peak tokens per minute** want the busiest minute, not a daily total. Tokens read from the cache are left out of **Input**. For most models they don't count toward input-token limits, a behavior called cache-aware ITPM (input tokens per minute). The two numbers apply to each model selected in **Which models?**. When one model needs different figures, the engineer writes them in the next field, **What are you building, and why do you need higher limits?**.